**Q: Which `input_tagging` value on the Claude apps gateway makes the Bedrock guardrail impossible to get around?**

None of them does. The `input_tagging` key (Claude Code v2.1.316 or later on the gateway server) controls where the gateway adds Amazon Bedrock input tags, and no value stops a developer who deliberately puts text where no tag goes.

Don't count on the guardrail to evaluate content the gateway doesn't tag. That includes, among others:

- messages that your chosen value leaves out
- tool definitions
- tool call inputs
- images and PDFs
- the system prompt, unless you set `all_messages_and_system`

Tool results, such as file contents and web pages that Claude's tools return, are another part of a request that you can't rely on the guardrail to check.